# Writing a config linter for Claude Sonnet 5.6 in Python

A platform team that hosts many customer-defined agents can scan their settings before switching them to `claude-sonnet-5-6`. This linter looks at MCP connector server names and at schemas for strict tools or structured outputs.

```python
import re

PLAIN = re.compile(r"[A-Za-z0-9_-]+")

def name_needs_test(name):
    return PLAIN.fullmatch(name) is None

def has_nullable(node):
    if isinstance(node, dict):
        return "nullable" in node or any(has_nullable(v) for v in node.values())
    if isinstance(node, list):
        return any(has_nullable(v) for v in node)
    return False
```

**Names.** The pattern passes `example-mcp` and flags both `localhost:8080` and the empty string, which Claude Sonnet 5.6 rejects with a 400 error. It doesn't measure length, and names that are too long fail as well. A flag is only a prompt to test: list the server in a real request to Claude Sonnet 5.6, and read the limits from the error if one comes back. A rejected name gets replaced in two places, `mcp_servers` and `tools`.

**Schemas.** Convert each `nullable` to an `anyOf` of the original schema and `{"type": "null"}`. Review schemas for other keywords that aren't part of JSON Schema and remove them, since most return a 400 error on Claude Sonnet 5.6.

**Applying fixes to open conversations.** Both repairs can alter history. A changed tool schema counts as an edit in a running conversation. A renamed server also needs the new `server_name` in every `mcp_tool_use` block that is sent back, which edits earlier turns. For an unavoidable edit such as that rename, send the `thinking-binding-controls-2026-08-01` beta header and set `prefix_mismatch_behavior` to `"drop_block"` until the conversation ends. Treat it as temporary, because dropping thinking blocks can raise output tokens.